**The `.claude/skills` directory in Managed Agents sessions**

The `.claude/skills` directory at the root of a GitHub repository is where Claude Managed Agents looks for skills to load from that repository. When a session mounts the repository, any skills in this directory are discovered automatically at session start. They are then available to the agent for that session.